**Fifteen minutes have passed and there is no scan result**

A publishing job gives each plugin version's content scan 15 minutes, a limit its authors picked themselves, and this time the Plugins API has no final result when the time is up. The job should not re-upload identical files. It should come back later and read the scan once more. When the limit has been reached several times with no change, the next step is to contact support. This is the procedure for a scan whose state is `processing`.